A backend engineer at a logistics firm has been asked to let an AI assistant look things up in the company's shipment API, and she wants to know how to lay out the Python file before typing anything. Anthropic's Python MCP Server Implementation Guide (`skills/mcp-builder/reference/python_mcp_server.md` in the anthropics/skills repository) includes a complete example server that she can follow from top to bottom. Imports come first, then the server object, constants, enums, Pydantic input models, shared utility functions, tool definitions, and finally the entry point:

```python
# imports
mcp = FastMCP("example_mcp")
API_BASE_URL = "https://api.example.com/v1"
# enums, Pydantic models, shared utilities, @mcp.tool definitions

if __name__ == "__main__":
    mcp.run()
```

The "Example" service and its API URL are placeholders. She substitutes her own service's name, following the guide's `{service}_mcp` pattern, and her own base URL.